`ListObjectsV2` can drive alerts for Enterprise Frontier Safeguards (beta) on Amazon S3. A recurring job calls it on `review-cases/` and `review-notices/` in the Case bucket, compares each list with the one from the previous run, and alerts on every new object. These prefixes hold Safety Cases (Anthropic's requests to investigate messages) and Safety Notices (messages from Anthropic). The Google Cloud Storage counterpart is the JSON API's `Objects: list` method, scheduled against `<organization ID>/review-cases/` and `<organization ID>/review-notices/`, where the folder is your Anthropic organization ID.